A board-game rules assistant contains a home-made scorer that counts the words in a player's question and guesses how hard Claude should reason about it. It misjudges often, since a short question about two conflicting cards can be the hardest one.

Adaptive thinking replaces that guesswork. In this mode Claude decides dynamically when to think and how much. It is the recommended thinking mode for Claude 4.6+ models: Fable and Mythos 5/5.1/5.2, Opus 4.6 and later, and Sonnet 4.6 and later.

With the Anthropic C# SDK, the assistant requests it on `MessageCreateParams`:

```csharp
var response = await client.Messages.Create(new MessageCreateParams
{
    Model = "claude-opus-5-6",
    MaxTokens = 16000,
    Thinking = new ThinkingConfigAdaptive { Display = Display.Summarized },
    Messages = [new UserMessageParam { Content = "Which card resolves first?" }],
});
```

On any of those models, the developer can delete the word-count scorer.